**Q: Can a Claude Code hook throttle commands that fire too often?**

The plugin-dev plugin's hook-development advanced reference (`anthropics/claude-plugins-official`) includes a rate limiting example. It keeps two lines in `/tmp/hook-rate-$$`: the current minute, from `date +%Y%m%d%H%M`, and a count. When the minute changes, or the file doesn't exist yet, the count is set to 1. Within the same minute, a stored count greater than 10 makes the script write a deny decision with the reason "Rate limit exceeded" to stderr and exit 2. Otherwise it increments the count, saves both values and exits 0.

```bash
rate_file="/tmp/hook-rate-$$"
current_minute=$(date +%Y%m%d%H%M)

if [ -f "$rate_file" ]; then
  last_minute=$(head -1 "$rate_file")
  count=$(tail -1 "$rate_file")

  if [ "$current_minute" = "$last_minute" ]; then
    if [ "$count" -gt 10 ]; then
      echo '{"decision": "deny", "reason": "Rate limit exceeded"}' >&2
      exit 2
    fi
    count=$((count + 1))
  else
    count=1
  fi
else
  count=1
fi

echo "$current_minute" > "$rate_file"
echo "$count" >> "$rate_file"

exit 0
```